**Q: The `resource` object in my Claude RBAC permission results keeps changing shape from row to row. Is that a bug?**

That is by design. In the Claude API's List RBAC Role Permissions response (beta, Claude Enterprise organizations only), `resource` is a tagged union: an object that takes one of several shapes, with a tag field saying which one. The tag is `resource.type`. It names the kind of resource the permission applies to and decides which identifier fields appear next to it. There are five kinds: `organization`, `connector_tool`, `connector_scope`, `connector` and `all_connectors`. Branch on `resource.type` before reading any identifier, rather than expecting one fixed set of fields on every row.